Endpoints, parameters and behavior that work today for billing customers with their own OAuth access tokens aren't guaranteed to stay the same. These Linked billing credentials belong to Claude Platform OAuth, and that service is a Beta Service, meaning prerelease software that might not suit production use. Two sets of terms apply to it: the Service Specific Terms, and your agreement with Anthropic, for example the Commercial Terms of Service.